An organization with more service accounts than fit on one page needs no cursor code when it lists them with an Anthropic SDK or the `ant` CLI, and the same is true of Workload Identity Federation (WIF) issuers and rules. Later pages load on demand during iteration. Rust does this with `auto_pager()`, PHP with `pagingEachItem()`, Ruby with `auto_paging_each`, C# with `Paginate()`, Java with `autoPager()`, Go with `ListAutoPaging()`, TypeScript with `for await`, and Python with a plain `for`:

```python
import anthropic

client = anthropic.Anthropic()

for service_account in client.organization.service_accounts.list():
    print(f"{service_account.id}: {service_account.name}")
```